**plan-payroll: personal data kept out of outputs**

The plan-payroll skill, one of the skills in Anthropic's Small Business plugin, names four kinds of personal data that Claude must not reproduce: a person's SSN, date of birth, home address and bank number. The ban applies to anyone and to every output of the chain, which runs cash-flow-snapshot, invoice-chase and payroll-prep in order. The skill points to the plugin's shared file `shared/personal-data.md` for this rule.